Testing a model on sample data reveals its performance on samples and no more. For an eval to reflect your task, its inputs should be real ones of your own, such as a consultancy's actual monthly project reports, and above all they should be blended to resemble what arrives in production. Claude Academy's Introduction to Evals course names the use of your own real inputs making cases task-specific.